**Q: Am I right that Claude Mythos 5.2 is supposed to be better at fixing vulnerabilities too, and not only at spotting them?**

Yes, that matches Anthropic's claim. On November 30, 2026, in announcing the model's availability in AWS GovCloud (US), Anthropic said that Claude Mythos 5.2 catches more vulnerabilities than its previous models and is better at reproducing and fixing them. The claim therefore spans three tasks: finding, reproducing and fixing. Anthropic paired it with a caution that people who know their systems are still needed to verify the findings, decide what matters most and approve each fix.